An airline-miles blog is adding two research agents. One rereads the same five airline award pages each week. The other follows readers' questions to whatever sites hold the answers. On Claude Managed Agents, these jobs call for different networking modes on the environment.

The weekly job's sites are known, so it fits `limited` networking with those five hosts in `allowed_hosts`. The `web_search` and `web_fetch` tools then reach only those hosts, and each one is open to the sandbox too.

The reader-question job can't list its sites in advance, and the mode for that case is `unrestricted`. It gives the entire sandbox full egress (open outbound access), not only the web tools. A developer setting this up for the blog's owner should offer `unrestricted` with that warning rather than pick it on the owner's behalf. If the owner accepts, secrets and sensitive files stay out of that sandbox.